**Q: My Claude API response has a content block with type "fallback" between two pieces of output. I never asked for that. What is it?**

It is a boundary marker. In a beta Messages API response (`POST /v1/messages`), a block with `type: "fallback"` (`BetaFallbackBlock`) marks the point in the `content` array where one model's output gives way to the next model's output. Three fields describe the handover. `from` names the model whose output ends there, `to` names the fallback model that writes what follows, and `trigger` says what caused the switch.

```json
{
  "type": "fallback",
  "from": {"model": "<model that declined>"},
  "to": {"model": "<fallback model>"},
  "trigger": {"type": "refusal", "category": null}
}
```

The block appears only where a preceding model actually ran in this turn and declined.